**Q: Can someone show me a complete Claude Code subagent file? I want one that tests my change but keeps its hands off the code.**

Here is a verifier subagent, saved as `.claude/agents/verifier.md`:

```markdown
---
name: verifier
description: Runs the app and checks the change works before the session reports done
tools: Bash, Read
---
Start the app with make run. Exercise the changed behavior and the two
nearest neighboring flows. Report what you ran, what you saw, and any
behavior that does not match plan.md. Do not fix anything; report only.
```

The frontmatter between the `---` lines sets the name, the description of when to use the subagent, and its tools, `Bash` and `Read`. The body holds the instructions: start the app with `make run`, try the changed behavior plus the two nearest neighboring flows, and report commands, observations and mismatches with plan.md. The final sentence tells it to report without fixing anything.